Does adding phased background runs to a Claude Managed Agents agent mean giving up its roster of agents? It does not. The agent can keep the roster and also gain the ability to run many agents in phases for broad jobs such as processing hundreds of documents. The second capability is dynamic workflows, and its entry in `multiagent` is compatible with a roster:

```
workflows: {type: "enabled"}
```